A `product_surface` starting with `office_agents` points to Claude for Microsoft 365 (Excel, PowerPoint, Word, Outlook) or the Google Docs, Sheets, and Slides add-ins. `cowork` means Cowork in Claude Desktop, `claude_code` means Claude Code in a terminal, Claude Desktop, or IDE extension, `claude_science` the desktop app, and `claude_in_chrome` the classic side panel and scheduled shortcuts. Coverage is stable for Cowork, Claude Code, and Microsoft 365, and beta for the rest. Run on users' machines under a Claude Enterprise sign-in, these are what the Compliance API calls local sessions.